The `networking` setting of a Claude Managed Agents environment restricts `web_fetch` and `web_search` under one choice only, `limited`. Its other choices place no restriction on these two tools of `agent_toolset_20260401`. For that reason both belong in the toolset's `configs` array explicitly, with `enabled: true` reserved for whichever one the job requires:

```json
"configs": [
  { "name": "web_fetch", "enabled": false },
  { "name": "web_search", "enabled": false }
]
```